**Before and after: turning on citations for a stored PDF**

A hiking club keeps its trail handbook in the Claude Files API, which stores files for use in Messages API requests. Its Python bot sends questions to `claude-opus-5-6`, and `uploaded.id` is the ID that `client.files.upload()` returned for the handbook. The club now wants citations, meaning references from the answer back to the document.

*Before.* The PDF enters the user message as a minimal `document` content block, the type used for PDFs and text documents:

```python
{"type": "document", "source": {"type": "file", "file_id": uploaded.id}}
```

This block is complete, because `title` and `citations` are optional fields.

*After.* The block gains both fields:

```python
response = client.messages.create(
    model="claude-opus-5-6",
    max_tokens=16000,
    messages=[{
        "role": "user",
        "content": [
            {"type": "text", "text": "Which trails close in winter?"},
            {
                "type": "document",
                "source": {"type": "file", "file_id": uploaded.id},
                "title": "Trail Handbook",
                "citations": {"enabled": True},
            },
        ],
    }],
)
for block in response.content:
    if block.type == "text":
        print(block.text)
```

*What changed.* `"citations": {"enabled": True}` enables citations. It belongs on the `document` block that carries the `file_id`, so the edit touches only the message request and the same stored file is used.

*What stayed.* The reply arrives as a list of content blocks. The bot walks `response.content`, tests `block.type == "text"` and prints `block.text`.

*What is billed.* The handbook's content counts as input tokens when a message uses it. The original upload was free, as are list and delete operations.